**Q: Remote Control dropped with "signed-in claude.ai account or organization changed on this machine." What are my options, in the terminal and in VS Code?**

Decide which account you want. To continue with the one that is signed in now, run `/remote-control` in your Claude Code terminal session, which starts a new Remote Control session under the current account or organization. In VS Code, run `/remote-control` in a new conversation. To return to the earlier one, run `/login`, sign in to the previous account or organization, and then run `/remote-control`. If a "This session belongs to another account" dialog appears in the terminal afterward, answer it and run `/remote-control` once more.